**Q: Which Anthropic products does Blank Metal actually use? I assumed an engineering firm would do everything in Claude Code.**

Claude Code is only part of it. Elli Rader, Chief Revenue Officer of Blank Metal, told Anthropic in a customer Q&A that the firm's primary tool is Claude Cowork, where the team handles client-facing deliverables, internal workflows and daily tasks. Claude Code belongs to the engineering side. Rader said every engineer is fully committed to it and that it powers around 90% of the work across internal projects and client builds. The third product is the API, which she described as what gets deployed for client implementations.